An agentic task that has to balance speed, cost and performance calls for moderate token savings, which on Claude Platform means the `medium` level of the effort parameter. A simpler job where top speed and lowest cost matter most, a subagent for example, can accept some loss of capability in return for significant token savings, and that is the `low` level. Treat both pairings as a general guide, and follow the recommendations for your specific Claude model if they say otherwise.